Returning client tool output to the Claude Messages API in a message made up only of `tool_result` blocks keeps the same turn going, and so does resuming after `pause_turn`. Because the turn continues, the web fetches Claude made in its previous requests remain on the tally. Only fetches run from code execution, by way of dynamic filtering, drop out of that carried-over count. This is how the web fetch tool's `max_uses` limit works, except with a Resumable Messages (beta) resumption token, where each request is limited separately.